**Running results follow the application's policy**

A running result is the `tool_result` with `"status": "running"` that makes a custom tool call async on the Claude API (on models that support async tools). When to send one is your application's choice, call by call. You can send one for every call of a tool that you know is slow. You can send one only after a tool has gone a few seconds without finishing. Or you can define a tool input of your own, such as `run_in_background`, and let Claude choose through it.